**Claude Code usage analytics: what an organization can measure**

Claude Code usage analytics is a reporting feature for Claude Console users and for owners of Team and Enterprise plans. It shows how an organization uses Claude Code, tracking productivity metrics and adoption patterns across teams.

The **Usage** tab describes activity, and its data refreshes daily. Five of its metrics cover the whole organization. *Lines of code accepted* is the total number of lines that the team has accepted from Claude Code suggestions, and *lines accepted over time* breaks accepted lines down by day. *Suggestion accept rate* is the percentage of Claude Code suggestions that the team accepts. *Activity trends* gives a daily view of active users and sessions. *Top commands* lists the Claude Code commands used most often across the organization.

The **Value** tab answers a different question: what is Claude Code returning to the organization? It summarizes usage and cost data at a glance through three figures, which are estimated productivity lift, cost per commit and estimated annual value.

A further group, **contribution metrics**, is in public beta. It helps Team and Enterprise organizations measure how Claude Code affects engineering velocity. The feature connects to the organization's GitHub account and tracks code shipping activity with and without Claude Code, so the organization can see where Claude Code makes a difference. Contribution metrics have narrower availability than the rest of the feature. They require GitHub Cloud, Console users can't use them, and organizations that have zero data retention (ZDR) enabled for Claude Code can't use them either.